A Terraform plan at a language-learning app company shows the Slack workspace block for Claude marked for destruction after a cleanup. The developer stops, worried that the apply will disconnect the workspace and wipe Claude's configuration for the whole company.

It won't. In Anthropic's Terraform provider, destroying an `anthropic_beta_claude_tag_slack_workspace` resource leaves both the workspace and its Claude Tag settings in place.

The same cleanup deserves more care if it touches channel blocks. Destroying an `anthropic_beta_claude_tag_slack_channel` resource removes that channel from Claude Tag and deletes its settings, sessions, memory and other Claude Tag data, and this can't be undone. To drop a channel from Terraform and keep it, replace its block with a `removed` block that sets `destroy = false`. Both resources rely on the Claude Tag API, which is in beta for Claude Enterprise organizations only.